The final result of an async tool call on the Messages API is an ordinary-looking `tool_result` block with two properties: it uses the `tool_use_id` of the original call, and it doesn't have `status: "running"`. Sending it ends a call that the application had left open with a running result. Because it comes after the call's first result, it's also a late result, which needs Claude Opus 4.8 or a newer model.

```json
{ "type": "tool_result", "tool_use_id": "toolu_01", "content": "227 passed, 1 failed: test_login" }
```